The advisor's `model` setting names the model that gives advice when a request uses the advisor tool on Claude Platform. The model that uses the tool is called the executor. With Claude Fable 5.2 as executor, the setting must be `claude-fable-5-2` (Claude Fable 5.2) or `claude-mythos-5-2` (Claude Mythos 5.2). The two have the same capabilities, but Claude Mythos 5.2 is limited to organizations verified through Anthropic's verification programs, such as the Cyber Verification Program. This requirement is a breaking change from Claude Fable 5.1.